Settings chosen by a user or an administrator decide how far a Skill can reach online on one of Claude's product surfaces. An author writing for that surface cannot assume connectivity, since the Skill could end up with complete access, with only some access, or with the network shut off entirely. The surface with this varying behavior is claude.ai, and the feature it affects is Agent Skills, the reusable packages of instructions and resources that Claude loads on demand when they are relevant to a request.